`error.type`, paired with the HTTP status code, is what a Compliance API error handler should branch on, because status codes and type values are part of the API contract. Message strings are stable enough for runbooks but might be reworded over time. A few responses share both a status and a type. Those are separated by `error.details.error_code` when the response carries one, and by the message when it does not.